**Per-call fee for bash or text editor tools on the Claude API?**

No. `bash` and `text_editor` are client tools: Anthropic defines their schemas, but your application runs each call and sends the result back. Client-side tools, whether you wrote the schema or Anthropic did, are priced the same as any other Claude API request, so you pay for input and output tokens. The tool definitions, calls and results still count among those tokens.

Server-side tools are the case to watch. Tools such as `web_search` and `code_execution` run on Anthropic's infrastructure, and server-side tools can incur additional charges based on their specific usage, on top of the tokens.